Inside a fitness-coaching app there is a helper class, written in an afternoon, that collects the pieces of a streamed Claude reply, stitches tool arguments back together and tries to track why the reply stopped. Each new feature adds another branch to it.

The Anthropic PHP SDK already ships this logic as `MessageAccumulator`, whose full class name is `Anthropic\Lib\Streaming\MessageAccumulator`. Fed the events of a stream, it builds the complete final message: parsed tool input, the stop reason and usage are all included. That makes joining deltas (the incremental fragments in a stream) by hand unnecessary.

```php
use Anthropic\Lib\Streaming\MessageAccumulator;

$accumulator = MessageAccumulator::forMessages();
foreach ($stream as $event) {
    $accumulator->accumulate($event);
}
if (!$accumulator->isComplete()) {
    throw new RuntimeException('The stream ended early');
}
$message = $accumulator->message();
```

Here `$stream` comes from `$client->messages->createStream(...)`. Tool input that isn't valid JSON comes back empty and needs validation before the tool runs.